**Checking what a Claude Console Workspace has used and cost**

Teams that split their API resources into Workspaces in the Claude Console can look up both consumption and expense, each on its own page. For how much has been used, open platform.claude.com/usage, which is the Usage page. For what it has cost, open platform.claude.com/cost, which is the Cost page.